An application that wants to display the full nested transcript of an agent run needs the text and thinking blocks that subagents produce. The Claude Agent SDK for Python can deliver those blocks as messages in the stream. Release 0.2.140 introduced the boolean that does so, `forward_subagent_text` on `ClaudeAgentOptions`, as the Python counterpart of the TypeScript SDK's `forwardSubagentText`.

```python
ClaudeAgentOptions(forward_subagent_text=True)
```